Access Transparency is a record, in the Compliance API, of access to your data by Anthropic personnel. For platforms that offer Enterprise Frontier Safeguards (EFS) to their customers, it turns on one workspace at a time in the organization that carries the customers' traffic, and the change is permanent. This rule holds on Claude Platform, on Claude Platform on AWS, and on Claude Models on Google Cloud (Anthropic managed).